**The `id-token: write` permission in Claude Code GitHub Actions**

`id-token: write` is the workflow permission that GitHub requires before it issues an OpenID Connect (OIDC) token. A Claude Code GitHub Actions workflow that uses Amazon Bedrock, Google Cloud's Agent Platform or Microsoft Foundry must include it, because the cloud provider exchanges that token for credentials. Put it in the workflow file, such as `.github/workflows/claude.yml`. Anthropic's example workflows for all three providers grant it alongside three other permissions:

```yaml
permissions:
  contents: write
  pull-requests: write
  issues: write
  id-token: write
```